Arjun followed the MCP Apps quickstart, then gave each of his two analytics views a distinct symbol when registering its tool. His server's tool list comes back without the field, so Claude has no per-view symbol to show.

MCP Apps are interactive interfaces inside a Claude conversation, and the cause here is the SDK version. The quickstart uses version 1 of the MCP TypeScript SDK (`@modelcontextprotocol/sdk`), which doesn't send a tool's `icons` through `registerTool` or `registerAppTool`.

Staying on version 1 leaves Arjun two choices. He can declare the icon in `serverInfo`, which gives all his apps one icon, or he can answer `tools/list` himself and include each tool's `icons`. Version 2 (`@modelcontextprotocol/server`) sends tool icons through `registerTool`, and through `registerAppTool` in JavaScript, so moving to it is another route. With either version, declared icons aren't available in every organization or conversation.